**The curl sample for Anthropic's Messages usage report has a `-d` flag, so I assume it's a POST with a body. Should I send `starting_at` as JSON?**

No. Get Messages Usage Report is a GET endpoint, and `starting_at` is a query parameter. The sample pairs `-d` with `-G`, which makes curl send a GET request and place the data in the URL's query string:

```bash
curl -G https://api.anthropic.com/v1/organizations/usage_report/messages \
    -H 'anthropic-version: 2026-10-21' \
    -H "Authorization: Bearer $ANTHROPIC_API_KEY" \
    -d 'starting_at=2024-10-30T23:58:27.427722Z'
```

The value is an RFC 3339 timestamp such as `2024-10-30T23:58:27.427722Z`. The Google Cloud (Anthropic managed) version of the call uses the same `-G` and `-d` pairing. This is a legacy Usage and Cost API endpoint; `GET /v1/organizations/analytics/usage` in the Usage and Cost Analytics API is the one for new integrations.